**Q: `claude -p` in my scripts stalls on MCP servers connecting. Way to skip the wait?**

Claude Code 2.1.89 (April 1, 2026) made two changes here. It added `MCP_CONNECTION_NONBLOCKING=true` for `-p` (print) mode, which skips the wait for MCP (Model Context Protocol) connections entirely:

```bash
MCP_CONNECTION_NONBLOCKING=true claude -p "summarize this repo"
```

The same release also bounded connections to servers passed with `--mcp-config` at 5 seconds, where Claude Code had previously blocked on the slowest server. The two are distinct: the 5-second bound caps the wait for `--mcp-config` servers, while `MCP_CONNECTION_NONBLOCKING=true` removes the wait and was added for `-p` mode.